**When one response asks for eight lookups**

Dana builds internal finance tools, and her agent loop reads only the first tool request in each Claude API response. She wants travel totals for a whole department without one model round trip per employee.

Programmatic tool calling (PTC) fits this job. Claude writes code that calls her tools from the code execution environment, and one response can then hold many tool calls. The Claude Cookbook PTC tutorial, published November 24, 2025, shows this with `claude-sonnet-4-6` and the Anthropic Python SDK (0.72 or later). Its second API response contained eight `tool_use` blocks for `get_expenses`, one per engineering employee from ENG001 to ENG008.

Dana's loop therefore has to walk every block instead of stopping at the first:

```python
for block in response.content:
    if isinstance(block, BetaToolUseBlock):
        result = tool_functions[block.name](**block.input)
```

Here `tool_functions` maps each tool name to her Python function.